**Q: Claude Tag in Slack: what handle do I mention? Is it @ClaudeTag?**

No, the handle is `@Claude`. "Claude Tag" is the name of the Slack integration, which is available on Team and Enterprise plans, while `@Claude` is what it runs as in your team's channels. When you want Claude to take on a task, type `@Claude` in the thread and describe the work. The handle represents your organization's shared identity, and its access is set by admins.